**Q: Kicking off iterative prompt optimization next week for an invoice-extraction service on the Claude API. Baseline is 97%. Anything to put in the kickoff note?**

Write down what the work can realistically move. Repeatedly changing a prompt or configuration and keeping whatever scores better on an eval is called a hillclimb. When the baseline sits at around 95% or above, as yours does, the eval has little headroom and cannot separate variants at the top. A hillclimb over it will mostly move cost or latency. Cheaper or faster extraction is still a useful result, so the project can be worth running. Say so before the first round, though, so that the people reading the results expect those gains and are not waiting for a large rise in the score.